**PowerShell commands to put the Claude Code folder on my PATH permanently?**

Two commands do it in Windows PowerShell. The first reads your current User PATH, and the second writes it back with the Claude Code install directory, `%USERPROFILE%\.local\bin`, appended:

```powershell
$currentPath = [Environment]::GetEnvironmentVariable('PATH', 'User')
[Environment]::SetEnvironmentVariable('PATH', ("$currentPath;$env:USERPROFILE\.local\bin" -replace ';+', ';').TrimStart(';'), 'User')
```

The change takes effect only after you restart your terminal. Once the new window is open, confirm that the shell now finds Claude Code:

```powershell
claude --version
```

This fix is permanent, so you apply it once. It helps only when `claude.exe` is already in that folder, so confirm that the native install exists first.